**Coverage of the Zoom plugin's Team Chat reference**

The Team Chat reference (`references/team-chat.md`) of the partner-built Zoom plugin in anthropics/knowledge-work-plugins covers 107 endpoint operations of the Zoom Team Chat API. They are spread across 69 path templates and grouped under 16 tags, a tag being a named group of endpoints. Chat Channels and Chat Channels (Account-level) are the biggest tags, with 16 operations each. Chat Messages follows with 15 operations, and Shared Spaces has 13.